The AWS MCP Server, which the Claude marketplace lists as "AWS MCP", makes all of its capabilities available through a single endpoint. Documentation search, service information, AWS API calls, sandboxed Python scripts and curated skills are all reached at that same endpoint. It comes with CloudWatch metrics and with access controls based on IAM.